**Choosing firewall rules for an MCP tunnel in Claude Enterprise**

The firewall rules for an MCP tunnel stack depend on how your network filters outbound traffic. Every case below concerns egress. The stack needs DNS and outbound connections, and you open nothing inbound.

*Your firewall matches exact hostnames.* Allow the hostnames that your deployment uses. For the tunnel client (`tunnel-client`), these are `elm.relay.anthropic.com` and `maple.relay.anthropic.com`. Anthropic gives notice before it adds a hostname, and you then update the rule.

*Your firewall supports wildcards.* You can allow `*.relay.anthropic.com` in place of the two tunnel client hostnames. Choose this when you want an added hostname to work with no firewall change. The wildcard replaces those two entries only, so other destinations such as `api.anthropic.com` still need their own rule.

*Your firewall matches IP addresses.* For the connections to Anthropic, allow outbound TCP 443 to the ranges that Anthropic's IP addresses page lists as inbound. The label can mislead: your rule is outbound even though the ranges you copy are the ones listed as inbound.

*Your traffic leaves through a forward proxy.* Set up a forward proxy for the tunnel, and ask the network team to allow the stack's connections to Anthropic. Those are the only connections of the stack that use it. Ask also for no time limit and no size limit on the tunnel client's connections, since closing one ends the calls running on it.